An online bookstore's Go backend builds its dependencies in one startup function and passes them explicitly to whatever needs them. The developer adding Claude-written book blurbs wants to follow that habit for monitoring too, handing the Claude client the exact object that should record its calls.

The Anthropic Go SDK has a client option for this. In OpenTelemetry, a tracer provider is the object that creates spans, the timed records of operations, and passes them to an exporter. `option.WithTracerProvider` gives a specific provider to a client at construction:

```go
provider := sdktrace.NewTracerProvider(sdktrace.WithSyncer(exporter))
defer provider.Shutdown(ctx)

client := anthropic.NewClient(
    option.WithTracerProvider(provider),
)
```

In this snippet `exporter` is a span exporter created earlier, for example with `stdouttrace.New(stdouttrace.WithPrettyPrint())`, and `sdktrace` is the alias for `go.opentelemetry.io/otel/sdk/trace`. The choice of provider is now visible on the line where the client is built.